Retrieval for a Claude application can call for two different services: converting content into vectors, and ordering candidate documents by relevance to a query. The first is done by embedding models and the second by rerankers. A single vendor makes both, and its embedding lineup spans models for general use, for multimodal input, for contextualized chunks, and for specific domains. That vendor is Voyage AI by MongoDB, one of the providers to assess because Anthropic has no embedding model.